Contract Review Summary is the opening part of the output defined by the `/review-contract` skill in Anthropic's Legal Productivity Plugin. It lists the document, the parties with their roles, the user's side, the deadline if one was provided, and the Review Basis. That last field says whether the review used the organization's playbook of negotiating positions or generic standards.

```
## Contract Review Summary

**Document**: [contract name/identifier]
**Parties**: [party names and roles]
**Your Side**: [vendor/customer/etc.]
**Deadline**: [if provided]
**Review Basis**: [Playbook / Generic Standards]
```